Claude for commerce, the open-source blueprint for a shopping agent and a merchant agent on Claude, uses a single-agent-with-skills design. Its other design elements are UI components as tools, safety enforced by the harness, prompt caching, memory, and evals. Anthropic's engineering post "A guide to the anatomy of effective commerce agents" explains how the agents are built and the reasons for these choices.